# How to set up parallel Claude Code sessions in git worktrees

Anthropic's Claude Code team names one habit as its biggest productivity unlock: keeping 3–5 Claude sessions running at once, each inside its own git worktree. A worktree is a separate working copy of a repository, so the sessions stay isolated from one another. Support for worktrees is native to Claude Code.

**1. Start each session in a worktree.** From the CLI, use the `--worktree` flag, with or without a name:

```
claude --worktree
claude --worktree my_worktree
```

Add `--tmux` when you want the session launched in a Tmux session of its own:

```
claude --worktree my_worktree --tmux
```

In the Desktop app, open the Code tab and check the worktree checkbox instead.

**2. Give the sessions names.** Claude Code names a session automatically after plan mode, using what you are working on. To choose the name yourself at launch, pass `--name`:

```
claude --name "auth-refactor"
```

**3. Make the sessions easy to tell apart.** The team recommends four measures:

- Name your worktrees.
- Create shell aliases such as `za`, `zb` and `zc` for jumping between them.
- Color-code your terminal tabs.
- Enable terminal notifications, so that you learn when any Claude needs your attention.

**4. Consider a worktree for investigation.** Many engineers reserve one "analysis" worktree that they use only to read logs and run queries.